To give `web_fetch` or `web_search` no domain filter of its own in Claude Managed Agents, there are two valid forms: drop the filter field entirely, or send it with the value `null`. An empty array is not a third option, because every domain list needs at least one entry and the API refuses one with none. The fields concerned are `allowed_domains` and `blocked_domains`, and the explicit form looks like this:

```json
{
  "type": "web_fetch",
  "name": "web_fetch",
  "enabled": true,
  "allowed_domains": null
}
```